**Q: A coworker told me that once you hit "Always allow actions on this site" in Claude in Chrome, it never asks you anything on that site again. True?**

Not quite. "Always allow actions on this site" gives Claude in Chrome ongoing permission to take multiple actions on a website without asking each time, but three protected actions still need your explicit approval:

- Downloading a file
- Entering potentially sensitive information into a page
- Granting authorizations

If Claude is working on an always-allowed site and reaches a file download, for example, it stops and asks you first. These checks don't cover everything, though. Claude may take unintended actions across the website under this permission, so grant it only to sites you completely trust.